Offering Claude a tool that is written as a Java class happens on the beta side of the Anthropic Java SDK. The request type is the `MessageCreateParams` from `com.anthropic.models.beta.messages`, the call is `client.beta().messages().create(...)`, and the response type is `BetaMessage`. The builder method that registers the class is `addTool(Class<T>)`, shown below with a weather tool class named `GetWeather`.

```java
import com.anthropic.client.AnthropicClient;
import com.anthropic.client.okhttp.AnthropicOkHttpClient;
import com.anthropic.models.beta.messages.BetaMessage;
import com.anthropic.models.beta.messages.MessageCreateParams;
import com.anthropic.models.messages.Model;

AnthropicClient client = AnthropicOkHttpClient.fromEnv();

BetaMessage response = client.beta().messages().create(MessageCreateParams.builder()
    .model(Model.CLAUDE_OPUS_5_6)
    .maxTokens(2048)
    .addTool(GetWeather.class)
    .addUserMessage("What's the temperature in Dallas?")
    .build());
```